The HIPAA status of dreams in Claude Managed Agents is "Not eligible." Dreams, currently in research preview on the Claude API, have Claude read an agent's memory store alongside earlier session transcripts and build a new store with duplicates merged and stale entries replaced. The status isn't particular to dreams: the same lack of HIPAA eligibility applies to all Managed Agents sub-features.